**Doesn't `ant auth logout` just delete a local file? I saw someone prefix it with `env -u ANTHROPIC_BASE_URL` and that looked paranoid.**

Deleting the active profile's tokens is only part of it now. From version 2.9.0 of `ant`, the Claude API's command-line tool, logout also revokes the tokens, and revoking means sending them to a server. `ant` sends them to the `base_url` saved in the profile, or, when the profile has none, to the host in `ANTHROPIC_BASE_URL`. If that variable names a proxy or gateway, the proxy or gateway gets your tokens.

```sh
env -u ANTHROPIC_BASE_URL ant auth logout
```

The `env -u` prefix removes the variable for that one command, so a proxy or gateway named there doesn't receive them.